**Finding the right tool type in the error text**

A developer building a market research assistant adds one of the tools that Anthropic defines to her Claude API request. The call fails with a 400 `invalid_request_error` containing the words `does not support tool types`. She had seen that phrase only in connection with computer use, as in this message from Claude Opus 5.5 on the Claude API:

```text
'claude-opus-5-5' does not support tool types: computer_20251124.
```

Her assistant doesn't use computer use at all, yet the error is expected. The Claude API returns the same message for any Anthropic-defined tool type that the requested model doesn't support.

There's no need to guess at other type names one request at a time. The message lists the accepted tool types after the words `Did you mean one of`. She logs the complete error message, reads that list, and updates the request with a type that appears in it.